Out of ideas, a developer at a landscaping franchise starts drafting a message that says only "Claude can't reach our quoting tool." The fix matching her error message changed nothing.

For an MCP tunnel in Claude Enterprise, the next stop is the Anthropic account team, and the report should hold the tunnel ID and domain, the time of the failure, the tunnel client's `doctor` output, and the log lines. She reviews the log lines before sending anything, because logs can hold sensitive data.

On a Helm install named `mcp-tunnel`, this command runs `doctor`, with `<pod>` replaced by a pod name:

```bash
kubectl -n mcp-tunnel exec <pod> -c tunnel-client -- \
  /tunnel-client doctor --config /etc/tunnel-client/config/tunnel-client-config.yaml
```

An install with another name uses that name in place of `mcp-tunnel`. A research preview tunnel on a release before 3.0.0 follows the upgrade from research preview or goes to the account team.